**Proof endpoints are a convenience layer**

The proof endpoints of the Access Transparency transparency log (beta) are optional. Hash tiles, the static cacheable blocks of hashes in the C2SP tlog-tiles format, form the primary interface, and a tlog-tiles client that supports ECDSA note keys can compute inclusion and consistency proofs from them. A generic client needs a thin wrapper that sends:

- the `x-api-key` header
- the `anthropic-version` header
- the `organization_id` parameter, when the key is a parent-organization key